**Do the types limit what the client can send and receive?**

The lead on a crossword-clue generator has been told to try something in the Claude API that isn't documented. Seeing no trace of it in autocomplete, he assumes the library would reject it and starts planning a second, hand-written HTTP layer.

That layer is unnecessary. The types in the Anthropic TypeScript SDK describe the documented API for convenience, but the library remains usable for undocumented endpoints, request parameters and response properties. At runtime, it doesn't check that a request matches its TypeScript type. On the way back, extra properties in the API's response are neither validated nor removed.

In practice he can call an unlisted path with `client.get` or `client.post`, mark an unlisted parameter with `// @ts-expect-error`, and read an unlisted response property with that comment or a cast. One caution applies: extra parameters are silently dropped on `DELETE` requests and on calls with no query or body parameters of their own.